**Restricting work to agents you named**

Listing agents in Claude Managed Agents (beta) does not by itself stop the session's agent, or a dynamic workflow, from defining unsaved helpers. That ability is enabled by default for delegation and for workflows alike. To switch it off, choose the mechanism to restrict (`subagents`, `workflows`, or the pair) and give its `inline_agents` field the value `{"type": "disabled"}`:

```json
"workflows": {
  "type": "enabled",
  "inline_agents": { "type": "disabled" },
  "predefined_agents": [{ "type": "self" }]
}
```

These fields require the `multiagent_20261001` type, which Amazon Bedrock does not support.